**Reminders in Claude Desktop tasks**

Reminders were added to tasks on the user's computer in Claude Desktop v20.12914.0 (2026-12-31), for third-party (3P) deployments that allow scheduled tasks. A user asked Claude to remind them or to check back later, and Claude went on in the same task at that time. Three situations delayed it: Claude was still working in the task, Claude was waiting for an answer there, or Claude Desktop was closed.